`mvn compile exec:java -Dexec.mainClass=QuickStart` is the Maven command that runs the Claude API quickstart for the Anthropic Java SDK. The `-Dexec.mainClass` property names `QuickStart`, which matches the file `QuickStart.java` in the project's Java source directory, usually `src/main/java/`. A Gradle project runs the same program with `gradle run`. Both routes require JDK 25 or later and the chosen build tool on the `PATH`.

```bash
# Maven
mvn compile exec:java -Dexec.mainClass=QuickStart

# Gradle
gradle run
```